**Enterprise Admin Console for Claude Desktop on 3P**

The Enterprise Admin Console is a way to deploy Claude Desktop on third-party (3P) in which the configuration lives in the organization's settings on claude.ai, hosted by Anthropic. Delivery is tied to sign-in: each user signs in with their work account, and the app then downloads the settings that apply to that user. This contrasts with configuration on the device, where the settings sit in a profile, a registry policy, a local file or a bootstrap server.